A graduate student's research program joins a meeting and must keep handling video frames while still reacting to events and stopping on her own exit flag.

The Windows message loop guide in the partner-built Zoom plugin (Anthropic's knowledge-work-plugins repository) describes a hybrid approach, which it labels "Our Solution". It combines non-blocking `PeekMessage` processing, which the Zoom Windows SDK needs to deliver callbacks, with custom exit conditions. The authentication wait loops on `while (!g_authenticated && !g_exit)` and drains messages each pass. The main loop sets `g_exit = true` on `WM_QUIT`, does other work such as `ProcessVideoFrames()`, and sleeps 100 milliseconds per iteration:

```cpp
while (!g_exit) {
    MSG msg;
    while (PeekMessage(&msg, NULL, 0, 0, PM_REMOVE)) {
        if (msg.message == WM_QUIT) {
            g_exit = true;
            break;
        }
        TranslateMessage(&msg);
        DispatchMessage(&msg);
    }

    ProcessVideoFrames();

    std::this_thread::sleep_for(std::chrono::milliseconds(100));
}
```